**The `cma-server-keys` Secret**

On Kubernetes, the `cma-server-keys` Secret holds both the server API key and the encryption key for self-hosted Claude Managed Agents. It is called `cma-onprem-server` if your objects have the earlier names. To replace the API key, with clients and your own workers stopped, change only `CMA_SERVER__API_KEY`. After saving the server logs, scale the server's Deployment to zero and scale it back up when its pods are gone. Give the new key to your clients, and then start them and your workers again.